**We stick to the documented API. Are we immune to minor-version breakage?**

*I maintain a .NET service that calls Claude in a fairly unusual way, but only through documented parts of the Anthropic C# SDK. I figured the SemVer exceptions were just about internals.*

Internals are only one of two exceptions. The `Anthropic` package generally follows Semantic Versioning (SemVer), but a minor version may also carry a backward-incompatible change when that change isn't expected to impact the vast majority of users in practice. That criterion concerns how many people are affected. It doesn't promise that nobody is. An application with uncommon usage could be among the few, even if it never touches undocumented code. Since you describe your usage as unusual, cover those paths with tests and run them on each minor upgrade.